**Calls still work, but the new tunnel pods aren't connected to Anthropic**

A Claude Enterprise MCP tunnel on Kubernetes can still be serving after a deploy even though its new pods never connected to Anthropic. The leftover old pods are doing the work, and they serve only until they restart, so whatever stalled the rollout needs an immediate fix. The state those new pods are missing is Ready. Only when every new pod is Ready and every old pod is gone does the change count as complete.